**Q: I just opened the model picker in Claude and there are four names in it. What's the difference between them?**

The four names are Claude's four models, and the model menu shows them in this order: Fable, Opus, Sonnet and Haiku. They differ along three lines. The first is capability, meaning the knowledge, reasoning and judgment the model brings to your task. The second is speed, or how quickly you get an answer back. The third is how much of your usage limit the model uses. Not everyone sees all four, because the models available to you depend on your Claude plan, and at work an admin can also decide which ones appear in your menu.